**Four mistaken assumptions about the MCP tunnel Helm chart**

Anthropic's Helm chart deploys MCP tunnels (a Claude Platform research preview) on Kubernetes. It authenticates to the Tunnels API either through programmatic access, which uses a Workload Identity Federation rule, or through manually provisioned credentials.

**"The chart will always make a tunnel for me."** Only programmatic access gives it that ability. There, the setup hook creates a tunnel during install when `tunnel.id` is `""`, and a `tnl_...` value attaches the release to a tunnel already created in the Claude Console. Manual provisioning begins with a Console-created tunnel every time, along with its tunnel token and tunnel domain.

**"Manual mode only means pasting a token."** The token from the Console is one of four tasks. The operator also generates a CA and server certificate, registers the CA in the Console, and delivers the credentials to the cluster as Secrets. Besides `helm` and `kubectl`, this work calls for `openssl` 1.1.1 or later.

**"The audience that the Console suggests is safe to accept."** The federation-rule form suggests `https://api.anthropic.com`, while the chart's default is `api.anthropic.com` with no scheme. Authentication fails unless the two strings are byte-for-byte identical. One side must change: type `api.anthropic.com` on the rule, or keep the suggestion and set this in `values.yaml`:

```yaml
api:
  wif:
    audience: "https://api.anthropic.com"
```

**"The renewal job needs federation too."** With programmatic access, a daily CronJob renews the server certificate as needed under its own ServiceAccount, separate from the setup component's. The renewal happens locally, with no call to the Tunnels API, so the Kubernetes RBAC granted by the chart is enough and the federation rule can leave it out.